**Q: Submitted the EFS form from our vendor's link. Got a message that our organization isn't eligible yet. Is it still in the queue?**

It isn't. When an Enterprise Frontier Safeguards (EFS, in beta) application started from a vendor's link goes through, its page in Anthropic's Verification Portal shows **In review**. That status is what you should see after submitting.

If a message appears instead saying that your organization isn't eligible yet, the portal didn't send the application. No decision follows, so waiting for a decision email from Anthropic won't get you anywhere. The message means that nothing was passed on for review, even though you filled in the form and submitted it.